**Q: If I give the law-student plugin my bar state and exam date, it plans my practice backward from that date, right?**

Yes. In Anthropic's claude-for-legal law-student plugin, the bar jurisdiction and target date are collected in Part 1 of `/law-student:cold-start-interview` and passed to `/law-student:bar-prep-questions`. That skill schedules MBE question sets and essay practice working backward from the exam date, filtered to the essay subjects of your jurisdiction. The interview asks for the jurisdiction and date only if you know them. When you mention a jurisdiction but give no target date, the skill has Claude point out the gap before it writes your profile and offer to fill it in at that point.